The Lumin extension in the Claude marketplace has two tools for working with documents. One is `upload_file_to_lumin`, which uploads documents to Lumin. The other is `lumin_markdown2pdf`, which takes Markdown and converts it into PDF. On quality and speed, Lumin's listing claims that the conversion yields high-quality PDFs in seconds.